A help-desk ticket lands with Oluwaseun: "Code says the version is different. Which one is it supposed to be?" He considers testing Claude Code releases one after another until the complaint goes away.

He doesn't need to guess. At his university, Code sessions in Claude Desktop on 3P go through a corporate launcher, the organization's program for starting Claude Code. When the launcher starts a Claude Code version that Claude Desktop doesn't accept, Claude Desktop stops it and shows the card `Your organization's launcher started a different Claude Code version`. The details of that card name the version, or versions, that Claude Desktop accepts. Oluwaseun should ask the user to read out or copy those details, then compare them with what the launcher runs. He should also confirm that the launcher runs the engine at the path Claude Desktop passes and not a separate copy of Claude Code.